**Design note: two silent paths in an overnight conversation pipeline**

*Context.* Our pipeline continues stored `claude-sonnet-5-6` conversations on the Claude API. It counts each conversation's tokens, then submits them through Message Batches. The histories contain thinking blocks, and each block must pass the prefix check, which fails when content before the block changed after Claude produced it. We want to learn when our own code edits a history.

*First silent path: the batch.* Our items currently omit `prefix_mismatch_behavior`. An item in that state is never given the 400 error about a block "bound to a different conversation." The API removes the invalid thinking blocks, and on some models it can let them through instead. The absence of that error therefore tells us nothing about our history handling.

*Second silent path: the count.* When token counting drops a block, that block's tokens are simply absent from the total. The response has no `input_transformations` array, which is the list that a Messages response carries beside `usage` under the beta header `anthropic-beta: thinking-binding-controls-2026-08-01` to report dropped blocks. The counting step cannot give us a block's `path` or `reason`.

*Decisions.*

- The code that builds each item states the behavior explicitly by writing `block_binding`, with its `prefix_mismatch_behavior` value, into that item's `params.thinking`.
- We treat the token count as a size estimate only.
- A separate Messages test sends the beta header and `"drop_block"` on every request of a session. It fails only on `input_transformations` entries whose reason is `prefix_binding_mismatch`.